Tidying a copy of a sandbox policy, a platform engineer is tempted to swap the per-session IDs in the allowed routes for wildcards so the file needs no filling in. The copy comes from the NVIDIA OpenShell demo for Claude Managed Agents in anthropics/claude-quickstarts.

There, `policy.yaml` has `SESSION_ID` and `ENVIRONMENT_ID` where those IDs go, and the host script `on-work.sh` fills them in before it creates the sandbox. The reason is that OpenShell matches a request's method and path, not its credentials. Given a wildcard, code in the sandbox could use the same routes to move data to any other session it had a credential for, including one in someone else's organization. She should keep the placeholders.

One wildcard does remain. The work ID in the last two routes is left open, so the same reasoning applies to the heartbeat and stop of other work items (queue entries for sessions) in that environment.